**Q: I already handle the Claude Managed Agents event stream. I assume the webhook events use identical names, so I can reuse my matching logic as is?**

Not safely. Some Claude Managed Agents webhook event names differ from the names on the session event stream. One example is the webhook event `session.status_idled`. There is also a `session.budget_reached` webhook event, whose name refers to a session's `budget`, the hard cap on one session's list cost. Both are noted in `cma-primitives.md` in the anthropics/launch-your-agent repository:

```
session.status_idled
session.budget_reached
```

Before porting a stream handler to webhooks, compare the names it matches against the webhook documentation at `/managed-agents/webhooks`.